**Two teammates, two different screens while Security Center is off**

*Funny thing: Priya and I both opened the Security posture page in claude.ai while it was off. She has a Turn on button, and I just get told to ask an organization owner. She isn't even an Owner! Bug?*

That's expected. The **Turn on** button appears for members who can turn the page off and on. If your only access comes from the **Security posture** row of a custom role (**Can view** or **Can manage**), you get no button, only that notice.

The notice names fewer people than can actually help. Besides an **Owner**, a **Primary owner** or a member whose custom role has **Owner access** can turn the page on. Since Priya has the button without being an Owner, she holds one of those two, so you can ask her.